# Declaration, Toolset, Vault: The Three Parts of an MCP Connection

Connecting a Claude Managed Agents agent (beta) to an MCP server, an external server that supplies tools, takes three pieces of configuration in the TypeScript SDK. Two belong to the agent, the reusable configuration that is created once, and one belongs to the session, a single run of that agent.

The first piece is the **declaration**. An entry in the `mcp_servers` array of `client.beta.agents.create` gives the server a `type`, a `name` and a `url`. It carries no authentication.

The second is the **toolset**. An `mcp_toolset` entry in `tools` gives the agent the server's tools, and its `mcp_server_name` repeats the declared `name`. It can share the array with the built-in toolset, `agent_toolset_20260401`.

```typescript
const agent = await client.beta.agents.create({
  name: "MCP Agent",
  model: "claude-opus-5-6",
  mcp_servers: [
    { type: "url", name: "my-tools", url: "https://my-mcp-server.example.com/sse" },
  ],
  tools: [
    {
      type: "agent_toolset_20260401",
      default_config: { enabled: true, permission_policy: { type: "auto" } },
      configs: [
        { name: "web_fetch", enabled: false },
        { name: "web_search", enabled: false },
      ],
    },
    { type: "mcp_toolset", mcp_server_name: "my-tools" },
  ],
});
```

Both web tools stay off unless the job needs the web. Under the `auto` permission policy a call can pause for approval. Answer `deny` when nobody is watching the run, and never answer `allow` to every paused call.

The third piece is the **vault**, which holds credentials for MCP server URLs. A session attaches one or more existing vaults through `vault_ids`:

```typescript
const session = await client.beta.sessions.create({
  agent: agent.id,
  environment_id: environment.id,
  async_tools: { type: "enabled" },
  vault_ids: [vault.id],
});
```